**First project with Claude Managed Agents: the agent opens a PDF spec, produces a new config file, then fixes a typo in an existing script. Which built-in tools cover those steps?**

Three file tools in the prebuilt toolset `agent_toolset_20260401` match your three steps:

- `read` opens the spec. It reads a file from the local filesystem and supports text, images, PDFs and Jupyter notebooks.
- `write` produces the config file, since it writes a file to the local filesystem.
- `edit` fixes the typo by performing string replacement in a file.

In a `cloud` environment, Anthropic runs these tools on the session's container. In a `self_hosted` environment, your own worker supplies and runs them.